A zero `time.Time` in the metadata of a Claude Files API file has a specific meaning in Go: the file has no expiry. The recommended way to read the value is to call `client.Files` without any beta header on Claude API Go SDK 1.65.0 or newer, because a request sending the old `files-api-2025-04-14` header receives the expiry value only for files where it is set. The field to inspect is `ExpiresAt`; below, `meta` is the result of `client.Files.Upload`.

```go
if meta.ExpiresAt.IsZero() {
    fmt.Println(meta.ID, "has no expiry")
}
```